**I've always written `cache_write` in our gateway's price overrides. A colleague says there are two cache write keys now. Is my config broken?**

Your config is still valid. In a Claude apps gateway's `gateway.yaml`, each `pricing.overrides` row needs five rates: `input`, `output`, `cache_read`, `cache_write_5m`, and `cache_write_1h`. The one exception is the legacy `cache_write` key, which fills in whichever cache write rate isn't set. A row with only `cache_write` therefore uses that value for both, and a row with `cache_write_5m` plus `cache_write` uses the legacy value for `cache_write_1h`.

The version of Claude Code matters here. Before v2.1.334, use `cache_write` in place of `cache_write_5m` and `cache_write_1h`.